**Renew or leave alone: one question about the proxy's certificate**

Before mapping a new route on a Claude Enterprise MCP tunnel, ask whether the proxy's server certificate is a wildcard. If the answer is no, a renewal is due, and the replacement must also cover the hostname that the route introduces. If the answer is yes, move on to the next step with nothing to change. Tunnels that still use the certificate issued by the setup component fall in the second group, because that one is a wildcard.